An astronomy lecturer wants a real example for her students of how partial observations can be stitched into a complete picture of the sky, including regions that nobody has looked at.

Anthropic's December 15, 2026 announcement about Claude Science, its product for scientific research, gives such a case from astrophysics. According to Anthropic, Claude Science was used to build the first full-sky ultraviolet map. It combined and calibrated surveys that each cover only part of the sky, then predicted the roughly one-third of the sky that had never been observed. Anthropic says the work took several days, compared with weeks by hand. One point for her class is that about a third of the map consists of predictions, while the rest comes from survey observations.